**`--forward-subagent-text` in Claude Code**

`--forward-subagent-text` is a flag that arrived in version 2.1.211 of Claude Code, Anthropic's agentic coding tool for the terminal. It includes the text and the thinking of subagents in stream-json output. A subagent is an agent that a Claude Code session spawns to take on delegated work. The same release added an environment variable, `CLAUDE_CODE_FORWARD_SUBAGENT_TEXT`, that serves the same purpose, so the behavior can be requested on the command line or through the environment.